`find_one_by` is an optional nested argument of the `anthropic_beta_skill` data source in the Anthropic Terraform provider. It has a single attribute, `source`, an optional String that filters skills by source. When `source` is provided, only skills from that source are returned: `"custom"` returns only user-created skills, and `"anthropic"` returns only Anthropic-created skills.

```terraform
data "anthropic_beta_skill" "user_created" {
  find_one_by = {
    source = "custom"
  }
}
```